**Since the old CA is lost anyway, why not have the Owner revoke it first and tidy the list?**

On a Claude Enterprise MCP tunnel, that revocation belongs to the final step of switching to a certificate authority (CA) that setup added, and it comes only after the tool call test passes. A proxy might still serve the old server certificate, and revoking a CA makes requests fail immediately on any install that still uses it. Once the test passes, follow the "Revoke an unused certificate" procedure: list the CA fingerprints that the tunnel's installs use, including stopped ones, and have an Owner compare that list with the unrevoked CAs under **Certificates**. The old CA is the one missing from your list.